**Revoking sessions on roles a Claude Tag role can assume**

Revoking sessions on a Claude Tag AWS role may not be the last step in cutting off Claude's access. If that role can assume other roles, and the connection's allowed hosts included an AWS Security Token Service (STS) host, even by way of `*.amazonaws.com`, revoke the sessions of those other roles as well. Keep in mind that a revocation hits everyone who uses the role in question, not only Claude.